# Code review: the workflow in an Agent Skill's `SKILL.md`

A contributor submitted these instructions for an Agent Skill that bundles `scripts/validate.sh` and `scripts/process.py`:

````markdown
## Workflow

1. Lint the project:
   ```bash
   npx eslint --fix .
   ```
2. Validate the input:
   ```bash
   bash /home/dev/my-skill/scripts/validate.sh "$INPUT_FILE"
   ```
````

**Comment 1: pin the linter.** `npx` downloads an npm package on demand, runs it and caches it. Write the version in the form `npx package@version`, for example `npx eslint@9.0.0`, so that the command behaves the same over time.

**Comment 2: state the prerequisite.** `npx` needs no install of its own because it is bundled with Node.js, yet the skill should not assume that the agent's environment has Node.js. Add a line such as "Requires Node.js 18+", and declare runtime-level requirements in the `compatibility` frontmatter field. Switching to `bunx eslint@9 --fix .` would be right only for a user whose environment has Bun rather than Node.js.

**Comment 3: remove the absolute path.** Bundled files are referenced by paths relative to the skill directory root, which the agent resolves by itself. The rule extends to script paths in code blocks inside `references/*.md` files, since commands run from that root.

**Comment 4: list the scripts.** Nothing here tells the agent that `scripts/process.py` exists. Name each script with a short description, then give the steps that run them.

The revised version:

````markdown
Requires Node.js 18+

## Available scripts

- **`scripts/validate.sh`** — Validates configuration files
- **`scripts/process.py`** — Processes input data

## Workflow

1. Lint the project:
   ```bash
   npx eslint@9.0.0 --fix .
   ```
2. Run the validation script:
   ```bash
   bash scripts/validate.sh "$INPUT_FILE"
   ```
3. Process the results:
   ```bash
   python3 scripts/process.py --input results.json
   ```
````